A media group gives each of its newsrooms a separate private path from Claude to that newsroom's archive tools. The administrator counts eight newsroom tunnels, tries to add a ninth, and claude.ai refuses with "Limit of 10 tunnels reached".

That message marks the organization-wide cap on MCP tunnels in Claude Enterprise: 10 per organization. The count covers every tunnel that isn't archived, and each research preview tunnel in claude.ai is included. In this case, two leftover research preview tunnels from an early trial account for the gap between eight and ten.

Archived tunnels fall outside the count, so archiving a tunnel that nobody uses makes room for the new newsroom. When planning further growth, the administrator should budget against 10 unarchived tunnels of both kinds combined.